**Eligibility for a Claude username**

Someone with an individual account on either the Max plan or the Ultra plan has access to a beta feature for picking a username and setting up a page where their artifacts are shared. Anthropic's December 15, 2026 changelog names these two plans and the individual account type. The beta feature they include is Claude profiles and usernames.